**`VITE_COPILOT_RUNTIME_URL` in the copilot-kit-ag-ui demo**

`VITE_COPILOT_RUNTIME_URL` is a variable that gets baked into the web app at build time in the copilot-kit-ag-ui demo, the Claude Managed Agents finance assistant in Anthropic's claude-quickstarts repository. The demo's `verify` skill confirms this by building with the variable set to a URL, shown here as `...`:

```sh
VITE_COPILOT_RUNTIME_URL=... npm run build
```

Grepping `web/dist/assets` afterward should find that URL in the built files.